# Troubleshooting: file checkpointing setup in the Claude Agent SDK

These entries apply to the Python and TypeScript Claude Agent SDKs. File checkpointing lets you restore files that Claude changed, using a user message's UUID as the restore point.

## `enableFileCheckpointing` or `rewindFiles()` isn't available

You may have an older SDK version installed. Upgrade it:

```bash
pip install --upgrade claude-agent-sdk                  # Python
npm install @anthropic-ai/claude-agent-sdk@latest       # TypeScript
```

## `message.uuid` is `undefined` or missing on user messages

The response stream isn't delivering checkpoint UUIDs because the `replay-user-messages` option is unset. Python needs `extra_args={"replay-user-messages": None}` in its options, and TypeScript needs `extraArgs: { 'replay-user-messages': null }`.

## "No file checkpoint found for this message"

No checkpoint data exists for the UUID you passed. Check three common causes:

1. The original session ran without `enable_file_checkpointing` (Python) or `enableFileCheckpointing` (TypeScript) set to true.
2. You resumed and rewound before the session had properly completed.
3. You saved the UUID of a user message that carries a tool result. Those messages aren't checkpoints.

## "ProcessTransport is not ready for writing"

Your code called `rewind_files()` or `rewindFiles()` after it finished iterating through the response. The SDK's connection to the CLI process closes when that loop completes, so the call has nowhere to go. Resume the session with an empty prompt and make the rewind call on the new query. Once the stream has completed, resuming is required for any rewind.